**Four errors to look for in a plugin slash command**

Four errors are worth checking for in a Claude Code plugin command. Two concern paths: a relative path where the `${CLAUDE_PLUGIN_ROOT}` variable belongs, and a hardcoded plugin path. One concerns permissions, namely forgetting to allow a tool that the command requires. The remaining one is leaving inputs unvalidated. This list of four is titled "Common Mistakes to Avoid" and comes from `examples/plugin-commands.md` in the command-development skill of Anthropic's plugin-dev plugin.